Role data for an RBAC (role-based access control) Group can be temporarily unavailable when the Anthropic Terraform provider reads it, and that situation differs from a group having an empty list of roles. Telling the two apart requires retrying the read. The public beta provider signals the temporary gap by returning `null` in the `role_ids` attribute of an item from the `anthropic_beta_rbac_groups` data source.